Freezing the access configuration of the Claude Code Discord plugin at its boot-time state is possible, at the cost of pairing. Pairing (approving unknown DM senders by a code) depends on writes while the server is running, so it cannot be used once the config is pinned. The pinned behavior replaces the usual re-reading of `access.json` on every incoming message and is switched on with this setting:

```
DISCORD_ACCESS_MODE=static
```